# Self-test: spot the error in each Claude in Amazon Bedrock call

Every item below targets the Messages API on Amazon Bedrock's `bedrock-mantle` endpoint in `us-east-1`. Find the mistake before reading the answer.

**1. A C# developer builds the client with `bedrock.NewMantleClient`.**
That function belongs to the Go SDK. C# uses a class from `Anthropic.Bedrock` and calls `client.Messages.Create(...)`:

```csharp
var client = new AnthropicBedrockMantleClient(new() { AwsRegion = "us-east-1" });
```

**2. A Go developer sends the message with the method name used in C#.**
Go's method is `client.Messages.New(...)`, on a client made this way:

```go
client, err := bedrock.NewMantleClient(
	context.Background(),
	bedrock.MantleClientConfig{AWSRegion: "us-east-1"},
)
```

**3. A TypeScript developer passes the region as `aws_region`.**
That spelling is Python's. TypeScript expects `awsRegion`:

```typescript
import { AnthropicBedrockMantle } from "@anthropic-ai/bedrock-sdk";

const client = new AnthropicBedrockMantle({ awsRegion: "us-east-1" });
const message = await client.messages.create({
  model: "anthropic.claude-opus-5-5",
  max_tokens: 1024,
  messages: [{ role: "user", content: "Hello, Claude" }]
});
```

**4. A cURL request supplies AWS keys with `-u` but has no signing option.**
A signed request to `https://bedrock-mantle.us-east-1.api.aws/anthropic/v1/messages` includes `--aws-sigv4 "aws:amz:us-east-1:bedrock-mantle"` alongside `-u "$AWS_ACCESS_KEY_ID:$AWS_SECRET_ACCESS_KEY"`.

**5. A signed cURL request with temporary credentials sends only the `content-type: application/json` header.**
Two more headers belong there: `x-amz-security-token: $AWS_SESSION_TOKEN` and `anthropic-version: 2026-10-21`.

**6. The cURL body contains `messages` alone.**
The JSON body should also hold `model`, for example `anthropic.claude-opus-5-5`, and `max_tokens`, for example `1024`.